A cruise line is bringing two thousand shoreside employees into its Claude Enterprise (claude.ai) organization. The developer's import job paces every call at just under 100 per minute, yet partway through the list the invitations start coming back as 429 Too Many Requests.

The job is watching the wrong ceiling. On the Admin API, creating an invite with `POST /v1/organizations/invites` has a limit of its own: 1,200 requests per hour. These calls do not count toward the 100 requests per minute that the other Admin API endpoints share for each organization. At 100 calls per minute, the job sends 1,200 invitations in twelve minutes.

The fix is two throttles. One keeps invite creation within 1,200 per hour, and the other keeps member lookups, group changes and the rest within 100 per minute. Exceeding either limit produces the same 429 status.